**`ZoomCCItem`**

`ZoomCCItem` defines the channel and its identifiers in the Zoom Contact Center SDK for Android. The identifier to use depends on the channel: chat, video and ZVA take `entryId`, while scheduled callback and campaign mode take `apiKey`. The `contact-center/android` skill in the partner-built Zoom plugin (anthropics/knowledge-work-plugins) counts these rules among its hard guardrails.

```
ZoomCCItem   // channel + identifiers
entryId      // chat, video, ZVA
apiKey       // scheduled callback, campaign mode
```